Trivia-night software at a pub chain sends some Claude Opus 5.5 requests on the quicker setting and resends them at normal pace when a rate limit error comes back. The developer drawing the system diagram has sketched two boxes, assuming the quick path and the normal path are separate services with separate data retention terms.

One box is enough. Fast mode, enabled on the Claude API with `speed: "fast"`, is the same Messages API endpoint with faster inference. Zero data retention (ZDR) applies regardless of the speed setting, so a request that ran fast and a retry that dropped `speed` are treated alike on that point. The diagram's caption should keep one caveat: fast mode's ZDR eligibility has restrictions that apply to Covered Models. The two speeds do differ in caching, since falling back from fast to standard causes a prompt cache miss.